A catering business receives orders as rambling emails, and its owner's developer wants dates, head counts and menu choices pulled out into tidy fields, then passed along to the booking system.

Tool use fits both halves of that job. As Anthropic described it in its March 13, 2025 post on token-saving API updates, Claude can interact with external client-side tools and functions, and developers can equip it with their own custom tools to perform tasks. Anthropic's two examples were extracting structured data from unstructured text and automating simple tasks via APIs. The developer could supply one custom tool for the order fields and another for the booking system's API. The same post announced that Claude 3.7 Sonnet supported calling tools in a token-efficient manner, in beta at the time.